**Q: New to SSO here. Our identity provider sends people's names under custom field names. Where do I tell Claude for Government what to look for?**

Use the **Attribute mapping** panel, an advanced option found in both the OIDC and SAML sections of the single sign-on settings. A tenant administrator opens it when the email, first-name, or last-name field arrives under a name other than the default.

The defaults depend on the protocol. With OIDC (OpenID Connect), Claude for Government expects the standard claims `email`, `given_name`, and `family_name`. With SAML, the email default already covers the common attribute names, while the names are expected as `firstName` and `lastName`. If your provider's fields differ from those, enter the mapping in that panel.